Every question typed into a Claude-based garden-care advisor gets a few lines of seasonal hints attached by the developer's server before it is sent. The advisor also calls a plant-stock tool. A nursery chain that owns the storage for its safety data will be able to read some exchanges, and the developer wants to know what those copies contain.

They are Transcripts, the readable copies of prompts and responses in Enterprise Frontier Safeguards (EFS) on Claude Platform. A Transcript shows three things: Claude's responses, tool calls together with their results, and user messages, including any text the developer adds to them.

So the seasonal hints appear, since they sit inside the user message, and so do the plant-stock calls and what they returned. The chain's bucket receives a Transcript only for a request that leads to a Safety Case.